**Q: If I use the Canvas API in the Zoom Video SDK for Windows, I can skip writing YUV conversion code entirely, correct?**

Correct. With the Canvas API, the SDK renders directly to your app's window, so no YUV conversion is needed on your side. You get the user's canvas and subscribe it to a window handle, as the Windows reference in the partner-built Zoom plugin (anthropics/knowledge-work-plugins) shows:

```cpp
IZoomVideoSDKCanvas* canvas = user->GetVideoCanvas();
canvas->subscribeWithView(hwnd, ZoomVideoSDKVideoAspect_PanAndScan, ZoomVideoSDKResolution_Auto);
```

Here `hwnd` is the target window, the second argument sets the aspect, and the third sets the resolution. Converting YUV to RGB yourself belongs to the other approach, the Raw Data Pipe, where the app receives frames and renders them.